**Processing the same message twice in one conversation**

A user asks Claude to "Summarize this long text", reads the summary, and then replies "The summary needs more focus on" a certain point. The second request resends the original message along with Claude's summary and the new instruction. If nothing was saved, Claude tokenizes, embeds and contextualizes that original message all over again, even though it finished and dropped the same computation moments earlier. The remedy for this duplication, for Claude on Amazon Bedrock, is prompt caching.